Is another round of outcome evaluation coming, or is it over? In the Claude Managed Agents beta, where an outcome is what the agent has been given to work toward, the answer lies in the result of the event that closes each evaluation cycle. Evaluation is over if that result is `interrupted`, `failed`, `max_iterations_reached` or `satisfied`, the four terminal values. A further cycle is on the way if it is `needs_revision`. The event to inspect is `span.outcome_evaluation_end`.